Sofia maintains a status board for a remote newsroom. She has a Zoom access token and a saved event subscription, but she is unsure what address to connect to and where the token goes.

The quick start in the WebSockets skill of the partner-built Zoom plugin for Claude, in Anthropic's knowledge-work-plugins repository, shows the form of the connection URL. It is `wss://ws.zoom.us/ws` followed by two query parameters: `subscriptionId`, which identifies the subscription, and `access_token`, which carries the Server-to-Server OAuth token. A comment in the skill's code says the URL comes from the subscription settings, so Sofia should look there for hers.

```javascript
// WebSocket URL from your subscription settings
const wsUrl = `wss://ws.zoom.us/ws?subscriptionId=${SUBSCRIPTION_ID}&access_token=${accessToken}`;

const ws = new WebSocket(wsUrl);
```

In this quick start, the token travels in the URL that is passed to `new WebSocket`.